**Kiwi.com connector for Claude: which tools does it expose?**

Two. The Kiwi.com listing in the Claude marketplace shows these tool names:

```
search-flight
feedback-to-devs
```

The first, `search-flight`, matches the connector's stated purpose, which is to bring flight search directly into Claude. The listing says that the connector supports one-way and round-trip flights, flexible dates, multiple passengers and all cabin classes. The second tool is named `feedback-to-devs`. Those two names make up the whole tool list of the Kiwi.com connector, which works with Claude and Claude Desktop.